**An activity of type `cmek_preserve` showed up in our Compliance API Activity Feed and nobody on my team recognizes it. What happened?**

Anthropic preserved a specific piece of your content beyond the standard retention window, and that event is the record. It comes from Access Transparency, the feature for eligible customers that reports human access to your organization's data by Anthropic personnel through the Compliance API.

Preservation is rare. One example is a safety review that confirms severely harmful content, which then has to be retained for an ongoing investigation. Under Access Transparency the action is logged and visible to you: each time content is preserved, a `cmek_preserve` event is written to your organization's Activity Feed.